Family recipes often run across several index cards, and a cookbook-building app has to turn them into one clean entry. Its developer sends each card photo to Claude in a separate API call and merges the replies in code. The merge breaks whenever an ingredient list starts on one card and finishes on the next.

Vision on the Claude API makes the stitching unnecessary, because one request may carry several images and Claude analyzes them jointly. The developer puts all three card photos into the `content` of a single `user` message as `image` content blocks, in reading order, and follows them with a text block asking a model such as Claude Opus 5.6 (`claude-opus-5-6`) for the complete recipe.

Joint analysis suits ordered material such as pages of a document. It is equally useful for comparing images or asking how they differ.